Amara, a data engineer, inherited a sprawling repository. She wants a Python script that explains its structure through a helper that cannot alter anything.

The Python Claude Agent SDK does this with a tool-restricted subagent, a separate agent instance that Claude invokes through the `Agent` tool. She imports the names from `claude_agent_sdk`, defines the subagent with `AgentDefinition` inside the `agents` parameter, and passes the options to `query()`:

```python
import asyncio
from claude_agent_sdk import query, ClaudeAgentOptions, AgentDefinition

async def main():
    async for message in query(
        prompt="Analyze the architecture of this codebase",
        options=ClaudeAgentOptions(
            allowed_tools=["Read", "Grep", "Glob", "Agent"],
            agents={
                "code-analyzer": AgentDefinition(
                    description="Static code analysis and architecture review",
                    prompt="Analyze code structure without making changes.",
                    tools=["Read", "Grep", "Glob"],
                )
            },
        ),
    ):
        if hasattr(message, "result"):
            print(message.result)

asyncio.run(main())
```

The `tools` list omits Edit, Write, and Bash, so `code-analyzer` examines code without modifying files or running commands.